Swagger Contract Testing, a Claude marketplace plugin for PactFlow and Pact contract testing, includes a component named Smartbear that is marked as running on the user's computer. The plugin also includes two hooks, each tied to a particular moment. The PostToolUse hook runs after a tool call, and the SessionStart hook runs when a session starts.